Changeability of a Bundle in the Claude Tag API (beta, Claude Enterprise organizations only) is settled at two levels. At the Bundle level, the on-call Bundle, Bundles with an unsupported attachment, and Bundles that Claude Tag manages for itself are closed to some or all changes. At the organization level, an organization with restricted changes can't add repositories, plugins, credentials, or domain entries. A request that edits a Bundle's contents (instructions, repositories, plugins, credentials, domain entries) can be stopped at either level.